`mcp_oauth`, `static_bearer`, `wag` and `environment_variable` are the four credential types for vaults, the per-user credential collections in Claude Managed Agents (beta). `mcp_oauth` serves MCP servers that use OAuth 2.0, and `static_bearer` serves MCP servers that accept a fixed bearer token. With `wag`, no token is stored and the agent calls an OAuth-protected MCP server as itself, not as a user. `environment_variable` covers CLIs, SDKs and direct API calls that authenticate through an environment variable, though self-hosted sandboxes do not support it yet.